**With design systems off, does the company default still apply?**

*I was told that disabling design systems in Claude Desktop on third-party (3P) just stops people from choosing their own, and that everyone falls back to the organization's brand. That's what I want. Correct?*

That isn't how it works. A design system holds the brand and style templates that Claude follows for designs and slides. With `artifactsDesignSystemsEnabled` set to `false`, users can't pick a design system for a conversation, and Claude applies neither your organization's default nor the user's own default. The exception is earlier work: a conversation that already uses a design system keeps it.

If you want the organization's default applied, leave design systems on. In that case users can still choose their own default. The key requires Claude Desktop 19.9903.0 or later.